Ranking by impact-to-effort ratio is the final step of a ticket-prioritization procedure in Anthropic's create-cowork-plugin skill. Before that ranking, Claude is told to read all ticket descriptions, categorize each ticket by type, estimate effort based on scope, and map dependencies, in that order. The five steps appear under the heading "Analysis Process" in the prompt of the `ticket-analyzer` agent, which belongs to the `engineering-workflow` example plugin in the knowledge-work-plugins repository.